**Q: Getting a `414` from the Claude for Government Compliance API when I filter on a long list of people. What's the cap?**

A request returns `414` when its URL is over 8 KiB or when it has more than 256 query parameters. Either condition triggers the error.

The `actor_ids[]` filter, which returns only events performed by the listed actors, is repeated once for each value, so a long list adds to both the URL length and the parameter count. When `actor_ids[]` is the only repeated filter in the request, send at most 135 values. For a longer list, split the actors across several requests. The 135 figure applies only to that case, and repeated `activity_types[]` values take up room in the same URL.